The `Current time:` line in the Claude Cookbook speculative prompt caching example (May 15, 2025, Python) is a timestamp placed at the start of the cached context text. Its purpose is to prevent cache sharing across different runs of the example. The timestamp is generated when the initial message is created, and that same message serves both the cache-warming request and the later request that carries the user's question to the Claude API.

```python
text = f"""
Current time: {datetime.datetime.now().strftime("%Y-%m-%d %H:%M:%S")}
Source to Analyze:
"""
```